Priya leads onboarding at a logistics firm. Her team has started working with Claude in its channels, and she wants new hires to follow one structured course that ends with a check of what they learned. So far she has been writing her own review questions in a spreadsheet.

Claude Academy, at academy.claude.com, offers a course called "Introduction to Claude Tag" that ends with such a check. The course has exactly one quiz, the "Course quiz", listed at 15 minutes. It sits in the closing part, "Check your understanding", and comes right after the last lesson, "Review your team's habits". The completion badge is the step that follows the quiz.

Priya can ask each new hire to work through the Claude Tag lessons, set aside 15 minutes for the quiz, and continue to the completion badge.